Tomás is building an interview planner for recruiters on top of a Model Context Protocol (MCP) server. His backlog is full of integration tickets: one for each calendar service and each email provider a recruiter might use, all of which he would have to maintain.

If he ships the planner as an MCP App, an interactive interface that renders inside an MCP host such as Claude Desktop, he can delegate those actions to the host. The app asks for an outcome, for example "schedule this meeting", and the host routes the request through the capabilities and tools that the recruiter has already connected. Tomás doesn't implement or maintain the direct integrations himself. Two conditions apply: the host works with what the user has already connected, and invoking those capabilities is subject to the user's consent.